**How to Connect Claude Code to Asana by Hand**

The Asana plugin for Claude Code needs a one-time setup. Running `/asana-setup` inside Claude Code and following its printed steps is the quickest way. The manual procedure has three steps.

**Step 1: Create an Asana OAuth app.** Open the Asana developer console at `https://app.asana.com/0/my-apps` and create a new app. Under **OAuth**, add this Redirect URL exactly as written:

```
http://localhost:8080/callback
```

Copy the app's Client ID and Client Secret, since the next step needs both.

**Step 2: Add the Asana V2 server to Claude Code.** Run the command below in your terminal. Do not run it inside a Claude prompt, because the secret is entered at a hidden prompt.

```bash
claude mcp add --transport http \
  --client-id YOUR_CLIENT_ID --client-secret \
  --callback-port 8080 \
  asana https://mcp.asana.com/v2/mcp
```

Put the Client ID from step 1 in place of `YOUR_CLIENT_ID`. The command registers Asana's V2 MCP server under the name `asana`.

**Step 3: Authenticate and verify.** The next time the `asana` server is used, Claude Code opens your browser on Asana's consent request. Approve it, then check the connection from Claude Code:

```
/mcp
```

The `asana` entry should be listed as **connected**.